**Exercise: repair a prompt for loan explanations sent as plain-text email (Claude API, Python SDK)**

An app asks Claude to explain monthly interest in emails that display no markup. Find three weaknesses in this system prompt.

```text
## Rules
- **Do not use markdown in your response**
- Explain the interest formula
```

**Answers**

1. The main rule is a prohibition. Telling Claude what to do is more effective than telling it what to avoid, so the line should become "Your response should be composed of smoothly flowing prose paragraphs."
2. The prompt is written in Markdown, with a heading, bullets and bold text. A prompt's formatting might influence Claude's, and stripping Markdown from the prompt can reduce the amount in the reply.
3. Math notation is never mentioned. Claude's latest models default to LaTeX, a markup notation for math, when they write expressions, equations and technical explanations. Plain text has to be requested.

An optional fourth step is an XML format indicator, a tag whose name describes the wanted style and inside which Claude writes.

**Repaired version**

```python
import anthropic

client = anthropic.Anthropic()

message = client.messages.create(
    model="claude-opus-5-6",
    max_tokens=1024,
    system=(
        "Your response should be composed of smoothly flowing prose paragraphs. "
        "Write the prose sections of your response in "
        "<smoothly_flowing_prose_paragraphs> tags. "
        r"Do not use LaTeX, MathJax, or any markup notation such as \( \), $, or \frac{}{}. "
        'Write all math expressions using standard text characters (e.g., "/" for '
        'division, "*" for multiplication, and "^" for exponents).'
    ),
    messages=[{"role": "user", "content": "Explain how monthly interest is calculated."}],
)

print(message.content)
```